Tracking export control updates, the Entity List and related final rules is most cleanly done from the index at `bis.gov/regulations/federal-register-notices`, and HIPAA enforcement, settlements and guidance can be caught through the department-wide press-release feed at `hhs.gov/rss`. The reg-feed-watcher catalog in Anthropic's regulatory-legal plugin, verified as of May 2026, points to these two addresses in entries where it found no dedicated feed. It located no public RSS for BIS (Commerce) and no direct RSS for HHS OCR.